**A mode that seems to have vanished from the menu**

Sam, a student building a course project, follows a tutorial that says to choose "Edit automatically" in the Claude Code VS Code extension. The entry isn't in his mode menu, and neither is Effort.

Version 2.1.335 (December 3, 2026) of the extension reworked that menu. "Edit automatically" was renamed "Accept edits", the name used in Desktop and the terminal, so that is the entry Sam should pick. In the new look, the extension's interface controlled by the `claudeCode.newLook` setting, the mode menu began listing only modes. Effort and Ultracode are found in the model menu and the `/` menu.

Sam also uses plan mode before big changes. The same release made sessions that a user put in plan mode reopen in plan mode after a reload, after a restart or from session history.